**Q: Renaming a workspace via the Claude API and I want it orange in the Console too. Can I send "orange" or "#F80"?**

Neither value is valid. In Update Workspace (`POST /v1/organizations/workspaces/{workspace_id}`, beta organization API), `display_color` is the hex color code that represents the Workspace in the Anthropic Console, and it has to match `^#[0-9A-Fa-f]{6}$`. That means a `#` followed by exactly six hex digits in upper or lower case, with a maximum length of 7 characters. Color names and three-digit shorthand don't fit the pattern, so write the color out in full.

The new name goes in `name`, which takes 1 to 255 characters, so an empty string isn't allowed.

```json
{
  "name": "Staging",
  "display_color": "#FF8800"
}
```